**A subagent went quiet and I can't tell if it's waiting for something or ran out of money. Where do I look?**

Check the `stop_reason` on its `session.thread_status_idle` event. In Claude Managed Agents multiagent sessions (beta), that one event covers two situations for a thread (the separate event stream in which an agent runs): it is awaiting input, or it has paused because the session's shared budget was reached. The budget pause shows as `stop_reason: budget_reached`.

The payload also gives `session_thread_id` and `agent_name`, which tell you which agent went idle. The `stop_reason` field has the same shape as `session.status_idle.stop_reason`, so parsing code that you wrote for the session-level idle event can handle the thread-level event too.